Before any planning begins, a change request should establish what the change is, which people it touches, whether its significance is Low, Medium or High, and what pushback is likely. In Anthropic's Operations plugin, these four points make up the Assess stage, which opens the assess-plan-execute-sustain framework that the `/change-request` skill applies when drafting a change management request.